**Pre-filling Claude's response in two APIs (Claude 3 era)**

Pre-filling means supplying part of Claude's response so that the model continues from it. As recorded in the Claude Cookbook guide "Retrieval augmented generation" (July 2, 2024, written for Claude 3-era models), the method depended on the API. In the Text Completions API, the pre-filled text was included in the prompt itself. In the Messages API, the last input message was given the `assistant` role, and the response continued from that message's content.